`archive` does not cut off all API access to a Claude Managed Agents memory store (public beta). Four actions stay open afterward: reading the store's memories, deleting them, redacting past memory versions (the immutable snapshots made on each change), and deleting the whole store. What ends is creating or updating memories, updating the store and attaching it to new sessions, and there is no unarchive.